**Can Claude Tag use my Google Drive in a Slack channel, or is that strictly a DM thing?**

Both are possible, under different conditions. Google Drive added to your own claude.ai account is a personal connector, listed under **Customize > Connectors**. In Claude Tag, your personal connectors apply in your one-to-one DMs with Claude.

Claude can also use them in a channel, with two limits: it uses them for your own tasks, and only after you allow it. Otherwise, a channel session works with the Claude Tag connectors that apply to that channel, which an Owner or a Claude Tag admin adds with credentials that belong to Claude's agent identity.